# How to sequence a Zoom Meeting SDK integration on Android

The Zoom plugin for Claude is a partner-built plugin in the GitHub repository anthropics/knowledge-work-plugins. Its Meeting SDK Android Guide recommends a working order for bringing the Zoom Meeting SDK (software development kit) into an Android app. The guide was checked against a local copy of the package `zoom-sdk-android-6.7.5.37500`, which holds `mobilertc.aar` along with sample apps and dynamic sample modules.

The five steps, in the order the guide gives them:

1. **Initialize and authenticate the SDK.** This comes before any attempt to join a meeting.
2. **Reach a first successful join in the default UI.** The default user interface is where the guide wants the first working join to happen.
3. **Add feature flags/settings and error handling.** These follow the first join.
4. **Move to custom UI only for required UX control.** The step is conditional: it applies when the app requires control over the user experience (UX).
5. **Add observability.** Observability here means being able to see what the integration is doing, and the guide names two targets: meeting status and SDK callback failures.

Two points about the order are easy to miss. Custom UI does not appear until the fourth step, after a join has already succeeded in the default UI and error handling has been added. Observability is last in the list, so under this sequence a developer adds monitoring of meeting status and failed SDK callbacks after the choice between default and custom UI has come up.